**Q: We need chat and recording. My understanding is that adopting Zoom's React hooks package means giving up the core Video SDK, so we'd have to choose one. Correct?**

That's mistaken. `@zoom/videosdk-react` is designed to work alongside the core `@zoom/videosdk`, and one app can use both. React hooks such as `useSession` and `useSessionUsers` cover the common patterns, like joining a session and listing participants. For advanced features, get the underlying client from `ZoomVideo.createClient()` and call methods such as `client.getChatClient()` and `client.getRecordingClient()`. The `ZoomVideo` default import comes from the core package:

```tsx
import ZoomVideo from '@zoom/videosdk';
import { useSession, useSessionUsers } from '@zoom/videosdk-react';

const { isInSession } = useSession(topic, token, userName);
const participants = useSessionUsers();

const client = ZoomVideo.createClient();
const chatClient = client.getChatClient();
const recordingClient = client.getRecordingClient();
```